**Is an error required when the MCP sampling `context` capability is missing?**

Suppose a Model Context Protocol (MCP) server sends `sampling/createMessage` with `includeContext` set to `"allServers"` or `"thisServer"`, and the client never declared `clientCapabilities.sampling.context`. No error is mandated for that case in the accepted design for sampling with tools. A MUST-throw rule had been written for it and was then crossed out in SEP-1577, the proposal created on 2025-09-30, which is a historical record and doesn't cover later protocol changes.